**The `Leads to` row**

`Leads to` is the sixth and last row of the meta block, the set of labeled rows describing a math check built with the `k12-check-for-understanding` skill in Anthropic's `k12-teacher-skills` repository. According to the skill's `references/math.md`, it lists the 1–2 most relevant forward-progression standards, those that come later in the progression, identified by code. It follows the `Prerequisite standards` row, which looks backward and gives 1–3 standards with a code and a short gist each.